**Model additions in the Anthropic Go SDK**

`claude-opus-4-1-20250805` was added to the Anthropic Go SDK (`anthropic-sdk-go`) in version 1.7.0 on 2025-08-05, a release that also removed older deprecated models. Claude Sonnet 4.5 followed in 1.13.0 (2025-09-29), `claude-sonnet-4-6` in 1.23.0 (2026-02-17), and `claude-mythos-preview` in 1.31.0 (2026-04-07). Version 1.47.0 (2026-06-05) later marked Claude Opus 4.1 as deprecated.